**`Authorization` and `Content-Type` in Update Bundle Credential**

The `Authorization` header authenticates the example curl request for Update Bundle Credential, a beta Claude API endpoint that changes a secret held by a Claude Tag Bundle. Its value is the word `Bearer` followed by the API key, which the shell reads from the variable `$ANTHROPIC_API_KEY`. The `Content-Type` header declares that the body is JSON:

```bash
-H 'Content-Type: application/json' \
-H "Authorization: Bearer $ANTHROPIC_API_KEY"
```